**Q: To confirm my plugin's analyzer script and config are in place, I'd need to grant the command `Bash(*)`, wouldn't I?**

The example in the command-development skill of the plugin-dev plugin (anthropics/claude-plugins-official) uses a narrower setting. Its plugin resource validation pattern for Claude Code slash commands declares `allowed-tools: Bash(test:*)`:

```markdown
---
description: Run plugin analyzer
allowed-tools: Bash(test:*)
---

Validate plugin setup:

- Script: !`test -x ${CLAUDE_PLUGIN_ROOT}/bin/analyze && echo "✓" || echo "✗"`
- Config: !`test -f ${CLAUDE_PLUGIN_ROOT}/config.json && echo "✓" || echo "✗"`

If all checks pass, run analysis.
Otherwise, report missing components.
```

`${CLAUDE_PLUGIN_ROOT}` resolves to the plugin's absolute path. The script is checked with `test -x` and the config with `test -f`, and each check echoes ✓ or ✗. The example runs the analysis if all checks pass and otherwise reports the missing components.